The sample `/pre-meeting` prep document in Anthropic's Claude for Financial Advisors plugin, written for the fictional Miller household, has a set order. An Executive Summary comes first and a Data Note second. Numbered parts follow, starting with 1. Client Snapshot, 2. Relationship Signals, 3. Since We Last Met, 4. Portfolio Review and 5. Planning Opportunities. `/pre-meeting` is the plugin skill that builds a client review prep document for an advisor.